**I cap history with `messages[-N:]`. I only drop whole turns and never edit text. Is that OK for preserved thinking on the Claude API?**

It isn't. Dropping the oldest turns changes the conversation that precedes the remaining `thinking` blocks, and the prefix check requires that conversation to be unchanged. A sliding window is reported as `rolling_truncation`, kind `blocks_removed`, and the `prefix_diff.py` script shows `messages[0..k] removed`.

Without the `compact-2026-09-04` beta, no client-side version of this window keeps the thinking. With that beta, on-demand compaction does keep it, on one condition: the window has to summarize the older turns. A window that only discards them doesn't qualify.